**I'm just getting started with the Output SDK and I'd like to use Claude Code with it. If I install the Output.ai plugin, will I need to explain the framework to Claude myself every time I sit down to work, or does something take care of that?**

The plugin takes care of it. Output.ai, a workflow development toolkit for Claude Code listed in the Claude marketplace, includes a SessionStart hook that auto-loads Output SDK conventions. The purpose, in the words of the plugin's listing, is "so Claude understands the framework before the first prompt." The conventions are therefore already loaded by the time you type your opening request.